**The `auto_approval` resolution type**

`auto_approval` is one of the types of the `resolution` field on a Claude API `spend_limit_increase_request`. It means the request was approved automatically under the organization's auto-approval setting, which raised the member's per-user limit for the request's `period` by a fixed amount for the rest of that period. Three further fields come with it: `amount` is the per-user limit the approval set, `increase_amount` is what was added to the limit that stopped the member, and `currency` is an ISO 4217 code. Both amounts are non-negative integer strings in the minor unit of `currency`.